**Q: One of my MCP servers in the Agent SDK has a tool that should need approval every time, and another that should never run. Can I set that per tool on the server config?**

Yes, if it is an sdk-type MCP server. Version 0.3.301 of the TypeScript Claude Agent SDK added per-tool permission policies to sdk-type MCP server configs. The config takes `tools` entries, and an entry carries a `permission_policy` with one of two values: `always_ask` or `always_deny`. Use `always_ask` for the tool that needs approval and `always_deny` for the one that should be refused.

These policies are applied at two points: on `initialize` and on `setMcpServers()`. The release added them for sdk-type servers specifically.